**Older models get cheap, don't they? I assumed legacy Claude Opus 4.6 would be the bargain option next to the current Claude lineup.**

It's actually the second most expensive of the five. Ranked by base input / output price per million tokens, Claude Fable 5.2 is highest at $8 / $40, and Claude Opus 4.6 follows at $5 / $25. Three current models cost less: Claude Opus 5.6 at $4 / $20, Claude Sonnet 5.6 at $2 / $10, and Claude Haiku 5.5, which starts from $0.10 / $0.50. Paying more doesn't buy larger token limits in this group, since all five models offer a 1M-token context window and 128K max output on the synchronous Messages API.